**What a gateway must leave intact for auto mode**

For Claude Code's auto mode to get its server-side checks through an LLM gateway, certain values must survive in both directions. Coming back from the upstream, tool-call identifiers have to match, meaning the `tool_use` IDs. The check results have to arrive too: a non-streaming response holds them in a top-level `safeguard_results`, while a stream puts them in the last `message_delta` event under `delta.safeguard_results`. Going out, the request needs its beta value, `dangerous-tool-use-2026-09-03`, along with the `safeguards` field.